Legacy ZDR for self-hosted Managed Agents is the one exception to a general rule: Claude Managed Agents workflow runs (beta) are not eligible for zero data retention (ZDR). A workflow run is the execution of a program that an agent writes to run many agents. Sessions, including those that contain workflow runs, are stateful resources, and their transcripts persist until you delete them.